An ocean-modelling lab wants an agent to rerun tide simulations and summarize the differences. The simulator is an in-house binary, and its input data sits on the lab's compute cluster. A researcher has been sketching ways to copy everything into a hosted sandbox.

Claude Managed Agents offers two environment types. With `cloud`, Anthropic provisions a sandboxed container per session. With `self_hosted`, the agent's tools execute on the developer's own worker while Anthropic still runs the agent loop.

Three signals point to `self_hosted`: tools must run on the developer's own infrastructure, secrets can't leave that infrastructure, or the job needs binaries or data that the cloud container won't have. The simulator and its datasets match the third signal. For the lab's simpler agent that only formats meeting notes, none of the signals apply, so `cloud` is the right choice.